Closing with no comment at all is the recommendation for spam or noise filed against the Claude Cookbooks repository, and any security concerns in such a post are to be flagged. Duplicates are treated differently: the reply points to the original issue or pull request (PR), and closing as duplicate happens if appropriate. Claude receives both sets of guidance from `.claude/commands/review-issue.md`, the review-issue command in the anthropics/claude-cookbooks GitHub repository.